"Are you looking for net-new companies, or filtering accounts already in your workspace?" is the question Claude is instructed to put to a user whose prospecting request could fit either Common Room object type. The first option corresponds to `ProspectorCompany` and the second to `Organization`. The instruction for such ambiguous requests comes from the Prospector usage guide in the Common Room plugin, a partner-built plugin in the GitHub repository anthropics/knowledge-work-plugins.